**Limits on a Claude Code marketplace `headersHelper` command? Length, output format, timeout?**

The rules are the same whether the helper sits on a marketplace's `url` source or on a plugin entry (Claude Code v2.1.238 or later).

The command text can be at most 500 characters, must be printable ASCII, and can't contain a run of four or more spaces.

For output, the command prints one JSON object to stdout that maps header names to string values, then exits 0 within 10 seconds:

```json
{"Authorization": "Bearer eyJhbGciOiJSUzI1NiJ9"}
```

A non-zero exit, a run longer than 10 seconds, or output other than a JSON object of string values stops the fetch or download that the command was run for.